**`load_items` in desk_agent**

`load_items` is the function in `desk_agent`, the auto-claims eval behind the Claude Cookbooks latency cookbook, that returns the tasks as dicts.

```python
load_items("final")
```

An agent loop may read `id`, `type`, `level`, `cluster`, `claim_id` and `user_turn`, and only `user_turn` goes to the model. `key` and any field starting with `_` belong to the tools and graders. `cluster` is the unit to resample by: pre-screens at the same repair shop share one cluster, and every other task is its own.